**How often does Claude run an attached skill?**

Some skills attached in an organization's Slack channels get run by Claude, while others may sit there without being used at all. To learn the run frequency of each attached skill, and to find the ones that go unused, an organization can look in Claude Tag analytics. The part that holds this information is the Skills view, a beta that Anthropic's changelog dated October 26, 2026.